**I'd like to run Claude Managed Agents on our own servers. How do I get access?**

Contact your Anthropic account team. Access to self-hosted Claude Managed Agents is something you request through them.

Your company may already have it, so check before you write. If you belong to a Claude Console organization that was already given access, sign in to the Claude Console at https://platform.claude.com and switch to that organization. If none of your organizations has access, the account team is the place to send the request.